**Capability compared with expertise: the case for Agent Skills**

In a January 22, 2026 article, Anthropic drew a line between what a general-purpose agent can do and what it knows about a field.

*Capability.* Anthropic calls Claude Code a coding agent and also a general-purpose agent that happens to work through code. Asked for a financial report, it can call APIs for research, keep data in the filesystem, analyze that data with Python and synthesize insights. The scaffolding can be as simple as bash and a filesystem.

*Expertise.* To show what was missing, Anthropic asked who should file your taxes: a math genius working from first principles, or a professional who has filed thousands of returns. Most people would pick the professional for having the right expertise, not for being smarter.

| | Math genius | Experienced tax professional |
|---|---|---|
| Method | Figures it out from first principles | Draws on thousands of past returns |
| Stands for | Agents at the time of the article | The expertise agents often lack |

Anthropic described agents as brilliant at reasoning through novel situations, yet often short of important context, not easily able to absorb an organization's expertise, and not learning automatically from repeated tasks.

Agent Skills were created to close this gap, which Anthropic kept meeting as it built and deployed agents. A skill is an organized collection of files holding domain expertise such as workflows, best practices and scripts. The plain file format is deliberate, because files work with what teams already have: a skill can be versioned with Git, kept in Google Drive and shared with colleagues. Skill creation is therefore open to people outside engineering, and Anthropic reported that product managers, analysts and domain experts were already building skills to codify their workflows.